Prospecting campaign results and prospect lists come into Claude through FINNY. Client records and context from meetings are provided by Wealthbox, Zocks, Jump and Nevis. Research, fund information or analytics arrive from Capital Group, Franklin Templeton, Invesco, MSCI and Vanguard, and the portfolio analytics, model portfolios and research of Advisor Center come from BlackRock. These third-party connectors are all named in the README of Anthropic's Claude for Financial Advisors plugin.